# How to download and start the self-hosted Agent Proxy on a Linux VM

The self-hosted Agent Proxy is a Claude Code component, in public beta, through which sessions on your self-hosted runners reach allowed hosts. These steps assume that the VM has the `agent-proxy` account, the certificates, the `agent-proxy` systemd unit, and the Agent Proxy key saved in its key file.

**1. Handle outbound access first.** When the VM sits behind an egress proxy, set the egress proxy settings before you download anything.

**2. Download the proxy.** Work in your own terminal on the VM and run the command as the proxy's account. Give the full path of that account's `claude` and the path of the key file:

```bash
sudo -u agent-proxy -H /var/lib/agent-proxy/.local/bin/claude self-hosted-agent-proxy download --key-file /etc/agent-proxy/agent-proxy-key
```

The license and beta notices appear first. The command then fetches the proxy version pinned by the Claude Code installation that ran it.

**3. Start the service.** Enable and start the `agent-proxy` unit.

**4. Confirm readiness.** On the VM, this request should return 200 within about 30 seconds:

```bash
curl http://127.0.0.1:8081/readyz
```

**5. Run `doctor`.** As the proxy's account, and again with the full path of its `claude`, run `claude self-hosted-agent-proxy doctor --key-file <path>`. It should pass.

**6. Test the hosts that sessions call.** Each one must answer the VM with an HTTP status and without a TLS error. If a host's certificate comes from a private certificate authority (CA), trust that CA on the VM.

**7. Tidy up.** If you use an outbound allowlist, close whatever egress you opened only for setup. Write down the expiry dates of the Agent Proxy key and the certificates.

The listener that runners connect to needs its own checks, from inside and outside the runners' network.